A systems architect has written twenty pages describing a new Model Context Protocol (MCP) capability, with pseudocode for each step. She has no time to build something production-ready and wonders whether the document alone will do.

It will not. A Specification Enhancement Proposal (SEP) needs a working prototype before it can be accepted, and pseudocode alone, or a design document without code, is not sufficient. She does not need production quality, though, and any of four forms qualifies: an implementation in an official SDK as a branch or fork, a standalone proof of concept of the key mechanics, integration tests that exercise the proposed behavior, or a reference server or client. A small standalone proof of concept would meet the requirement.